A single paragraph of social copy and a 2,500-word blog draft can sit in the same marketing legal review queue at Anthropic. Planning documents with a dozen-plus tabs go through it too, as do email series written in multiple variants across multiple touchpoints. This account of what Anthropic's legal team receives for review comes from the company's August 28, 2026 post, "How Anthropic employees use Claude Tag."